**Why Claude Code edits `AGENTS.md` when asked to change a linked `CLAUDE.md`**

If Claude Code's Edit or Write tool declines to change `CLAUDE.md` and Claude is directed to `AGENTS.md` instead, `CLAUDE.md` may be a symlink. Those two tools won't write through symlinks, although reading through the link works. Projects end up this way when they need nothing Claude-specific and want `AGENTS.md` to serve as the only instruction file. The link comes from this command, which is silent on success:

```bash
ln -s AGENTS.md CLAUDE.md
```

Repositories with Windows users should import the file with `@AGENTS.md` rather than link to it.